**How to set up a lesson's Design canvas**

These steps come from `rendering/claude-artifact.md`, part of the `k12-lesson-plan-creation` skill in Anthropic's anthropics/k12-teacher-skills repository. They describe what Claude is told to do before any printable page is written. An artboard here is one printed page on the canvas, and a canvas page is a named group of artboards.

1. **Check that a canvas is needed.** If no document became Design pages, Claude skips the canvas.
2. **Create it with the lesson title alone.** The canvas is made from the Design type, and the artboards come afterwards.
3. **Read the reply.** It contains the Design type's own instructions and the canvas link. From that point Claude follows those instructions for writing the canvas's data and formatting each artboard.
4. **Look for a second tool.** Reading and writing the canvas's data may require one, and Claude should load it before concluding that the canvas can't be written to.
5. **Fall back if necessary.** When the canvas can't be created or written, every document is produced as a Word file with `rendering/docx.md`, and no canvas is mentioned.
6. **Settle the design system without asking.** Claude uses one that is marked as the default or one the teacher names. In any other case it does not raise the question.
7. **Write the settings first.** They consist of the full ordered list of artboards, the canvas pages and the page the canvas opens on, which is the first document's. Each document gets one plainly named page, such as "Lesson plan", "Student materials" or "Observation template".
8. **Write the artboards.** They go in one batch per document, each on its own document's canvas page, so that exporting one page's artboards yields exactly that document.